# Reclaiming disk space from last month's release

Disk space is tight on the host that runs a garden-planning app's agents. The developer upgraded self-hosted Claude Managed Agents on Docker Compose, and figures the previous release's directory has its own leftover volumes that this command would safely remove:

```bash
docker compose down -v
```

That assumption is wrong, and running it would destroy live data. After an upgrade, the old and new Compose directories control one and the same stack. The `-v` option deletes the database, and it does so from the old directory exactly as it would from the new one.

Whichever directory the terminal is in, leave `-v` off `docker compose down`. The old archive, images and settings are also worth keeping, since a rollback uses them.